Eligible is the HIPAA status given to requests at `/v1/messages` with a `search_results` source. The Claude Platform feature behind that entry is search results. It works through content blocks of type `search_result`, which hold text that you supply, such as passages retrieved from your own documents, so that Claude can attribute its answers to them. No other endpoint appears as applicable for this status.